A dog training app started on Claude Opus 5.5 with this setup, and the team is now considering a different model while leaving the rest of the line alone:

```swift
ClaudeLanguageModel(name: .opus5_5, auth: auth, fixedEffort: .xhigh)
```

The `fixedEffort:` argument needs a second look before the swap. It pins Claude's effort level for every request, and the level must be one the model accepts. There are five levels: `low`, `medium`, `high`, `xhigh` and `max`. Models differ in which they take, and some don't accept effort at all.

In Claude for Foundation Models, the beta Swift package for Apple's OS 27 betas, each `ClaudeModel` value declares the levels its model takes, if any. The team checks the new model's declared levels and picks one of them. If the model takes none, they drop the argument. With no effort sent, the API uses that model's default level.